**Both compliance statuses for the Claude memory tool carry the same fine print, right? I assumed the Covered Models restriction hit HIPAA too.**

The two statuses are worded differently. For HIPAA, the memory tool is listed simply as "Eligible," with no details or qualifiers attached. The Covered Models restriction appears only on the zero data retention (ZDR) status, which reads "Eligible (restrictions apply to Covered Models)" and adds that memory storage is client-side, with data retention under your control.

Both statuses refer to the same thing: `/v1/messages` requests that include the `memory` tool, the feature through which Claude saves files in one conversation and retrieves them in another. When you record them, put the Covered Models caveat next to ZDR and leave the HIPAA entry as a plain "Eligible."